A rewritten subagent tool description for Claude Fable 5.2 states what a subagent adds to a session's cost, says when delegation is worth it and when it isn't, and explains how to brief a subagent the model starts. Adapt it to your own requirements. If the model still delegates too much, say more about what a subagent costs in your harness and test the change. In Anthropic's testing at `high` effort, a longer description focused on cost roughly halved the number of subagents compared with a shorter version.